The `mcp dev` command of the Python MCP SDK now starts version 2 of the MCP Inspector, the browser-based tool for testing MCP (Model Context Protocol) servers. Version 2 has a runtime requirement of its own: Node.js 22.19 or later. Tutorial pictures and videos may still show version 1, but running the command below brings up version 2.

```bash
mcp dev mcp_server.py
```